**Q: My `claude -p` script waits for subagent results fine, but in the terminal I can't get Claude to wait. Why the difference?**

Whether Claude can wait for a subagent depends on where Claude Code is running.

In `claude -p` and the Agent SDK, Claude can wait on its own judgment or because you ask it to.

In an interactive terminal session, in VS Code, and in desktop app sessions on your machine, fork mode is on by default, and you have to turn it off before Claude can wait. Setting `CLAUDE_CODE_FORK_SUBAGENT` to `0` does that. The alternative is setting `CLAUDE_CODE_DISABLE_BACKGROUND_TASKS` to `1`, which makes Claude wait for subagents but also turns off background commands and stops Ctrl+B from moving anything to the background.